# Design Note: What Plugins Handle in Claude Science

Several features that were separate in the closed Claude Science desktop app are handled by plugins now that Claude Science is part of Claude. This note covers three of them.

**Scientific databases.** The desktop app offered scientific databases as featured connectors, which were on by default. In Claude, you reach them through the skills and connectors in the Claude Science plugins. A person looking for a database they used before should look in those plugins.

**Specialists.** A Specialist made in the desktop app has a plugin as its counterpart in Claude, and there are two ways to get one. The first is to add your app work through claude.ai/move-claude-science, which brings your Specialists over as plugins unless your organization has HIPAA compliance enabled. The second is to rebuild a Specialist yourself by making a new plugin that has the same skills and instructions. Claude uses those skills and instructions in two cases: when they match the task, and when you pick a skill.

**NVIDIA BioNeMo NIM.** A BioNeMo NIM connection made in the desktop app is not transferred to Claude. Its replacement is a new plugin for NVIDIA BioNeMo NIM, which you find in the Claude Directory.

| Desktop app feature | In Claude | Where it comes from |
| - | - | - |
| Featured database connectors | Skills and connectors | The Claude Science plugins |
| Specialist | Plugin | Moved with your app work, or recreated by you |
| BioNeMo NIM connection | New plugin | The Claude Directory |